**How Claude Code decides whether an action continues after a hook**

After a hook script runs in front of a tool call or a submitted prompt, Claude Code has to choose between proceeding and stopping. It sorts the run into one of three results: a success, a blocking error, or a non-blocking error. The sorting is based on the process exit code, with 0 for the first, 2 for the second, and every other number for the third. Runs that break in another way, for instance a script that never launches, also land in the non-blocking group. JSON on stdout may alter the result.